The `slack-messaging` skill in the partner-built Slack plugin (anthropics/knowledge-work-plugins) sets out several guidelines for length and layout. A Slack message should aim for 1-3 short paragraphs, and a long one is a reason to consider a Canvas, a formatted document in Slack, instead. Distinct thoughts get blank lines between them. Anything with 3+ items should be a bulleted list rather than a run-on sentence. Names, dates, deadlines and action items are marked with `*bold*` so they stand out when scanning.